**Field guide: the body of a Linked billing pushed authorization request**

An approval in Linked billing, a beta feature of Claude Platform OAuth, begins with a server-side call. The back end POSTs JSON to `https://auth.claude.com/v1/oauth/par`. This pushed authorization request delivers the approval's details from the back end instead of through the browser, and the response contains a `request_uri`. The fields fall into four groups.

| Purpose | Field | Value |
| --- | --- | --- |
| Identify the app | `client_id` | The app's client ID |
| | `client_assertion_type` | `urn:ietf:params:oauth:client-assertion-type:jwt-bearer` |
| | `client_assertion` | A JWT from your identity provider for the app's **Expected audience** |
| Describe the link | `scope` | `billing:attribution` |
| | `connection_type` | `organization_shared` |
| | `connection_auth_target` | `platform` |
| | `user_profile_id` | ID of the user profile that stands for the customer |
| Set up the return | `response_type` | `code` |
| | `redirect_uri` | The app's registered redirect URI |
| Secure the round trip | `state` | A value stored on your back end |
| | `code_challenge` | Made from the PKCE code verifier, a random secret |
| | `code_challenge_method` | `S256` |

Two fields in the second group mark the call as a Linked billing request: `connection_type` and `connection_auth_target`.

The scope has one variation. Asking for `billing:attribution offline_access` also returns a refresh token, provided **Offline access** is turned on for the app. Whether a refresh token is needed depends on how the back end bills. If a customer is already linked, adding `offline_access` makes a new connection that replaces the earlier one.